**Handling `scan_unavailable` in a security job**

`scan_unavailable` is a reading that a scanned plugin can show in a Claude Enterprise Plugins API response. If every scanned plugin in a response reads this way, scan results might be unavailable. In that case, skip the `content_scan` tests for those plugins in this run, and do not count the result as a change. Flag a plugin if it reads `scan_unavailable` when others do not, or if it does so in several runs in a row.